Kwame, a freelance data analyst, sees a social media post with an install link for a handy "MCP server." He has added several Model Context Protocol (MCP) servers this way and no longer looks at what they run.

His habit is one of the risks listed in SEP-1024, the MCP proposal created on 2025-07-22. It identifies social engineering as an attack vector of one-click local installation: users grow comfortable executing commands labeled "MCP servers" without proper scrutiny, leaving them open to malicious configurations. It also lists arbitrary code execution: attackers can embed harmful commands in MCP server configurations and spread them through legitimate channels, including repositories, documentation and social media. A familiar-looking origin therefore proves little. When his MCP client shows its consent dialog, Kwame should read the full command and arguments, and cancel if they look wrong.